**Q: I listed a docs site in `allowed_domains`, yet my Claude Managed Agents agent still can't fetch from it. What else could be in the way?**

Look at the environment's networking. In Claude Managed Agents (beta), an environment with `limited` networking has an `allowed_hosts` list, and that list also applies to the `web_search` and `web_fetch` tools. A host missing from it is a likely cause.

Then review the toolset `configs` entry, where both web tools are tuned:

- `enabled` turns the tool on or off.
- `allowed_domains` and `blocked_domains` restrict which sites it can reach.
- `user_location` localizes search results.
- `max_content_tokens` caps fetched content.

Confirm that `web_fetch` is enabled and that the site does not appear in `blocked_domains`.